An e-commerce platform creates an agent for each of its merchants, several hundred so far. Farah, who maintains the nightly export job, tried requesting "page 2" and "page 3" by number, the way she does with other services.

List Agents (`GET /v1/agents`) in the Claude API's Managed Agents beta pages with a cursor instead. Each response contains `next_page`, an opaque value marking where the following page starts. Farah takes that value from the previous response and sends it unchanged as the `page` query parameter of the next request. Below, `$NEXT_PAGE` holds it:

```bash
curl -G https://api.anthropic.com/v1/agents \
    --data-urlencode "page=$NEXT_PAGE" \
    -H 'anthropic-version: 2026-10-21' \
    -H 'anthropic-beta: managed-agents-2026-04-01' \
    -H "Authorization: Bearer $ANTHROPIC_API_KEY"
```

The first request omits `page`. Her loop repeats the call and stops when `next_page` comes back null, which means no more results remain.